Pointing at one particular upload in the Claude Files API takes nothing more than its ID, passed as a bare string. The ID can be a literal such as `"file_011CNha8iCJcU1wXNR6q4V8w"` or the `id` field of a listed file, as in this TypeScript loop:

```typescript
for await (const f of client.files.list()) {
  const meta = await client.files.retrieveMetadata(f.id);
  console.log(meta.filename);
}
```

Three methods take this string argument: `retrieveMetadata`, `delete` and `download`, all on `client.files`. They run with no beta header on Anthropic's SDK 0.119.0 or later, but not on Amazon Bedrock or Google Vertex AI.